`server/discover`, the Model Context Protocol (MCP) method that reports a server's protocol versions, capabilities and identity, places different obligations on each side in specification version 2026-07-28. Servers MUST implement it. Clients are free to call it or leave it out, because calling it is optional and a client doesn't need it in order to use the server. One recommendation applies on stdio: a client that supports both modern and legacy servers SHOULD send it first.